**Getting a Slack channel ready for deletion from Claude Tag**

A channel with Claude still on is usually refused when a Claude Enterprise organization tries to remove it through the beta Claude Tag API. Preparation therefore begins with looking up the `slch_` ID and turning Claude off. One group skips the second part: organizations with a restricted compliance configuration (zero data retention is an example) can't alter the setting, and their removals go through while Claude is on. Everyone else sets `enabled`, or `Enabled` in C# and Go, to `false`.